# Briefing: Respecting the User's Time in the regulatory-legal Interview

**Subject.** The cold-start-interview skill of the regulatory-legal plugin, part of Anthropic's claude-for-legal repository on GitHub.

**What the interview has to collect.** Running `/regulatory-legal:cold-start-interview` gathers three kinds of information: the regulators the user watches, the user's meaning of "material", and the location of their policies. The answers go into a plain-text file that the plugin consults every time it runs. None of them is permanent, since everything answered can be changed later.

**No retyping.** Much of what an organization knows about itself is already on paper, and the skill tells Claude to start from that assumption. For items such as a playbook, handbook, style guide, escalation matrix, company description, jurisdiction list or matter portfolio, a request for a link or paste comes before any request to type from memory. "Paste a link or a doc, or give me the short version" is the standard ask whenever the answer would run past a sentence. The skill states that an interviewer who makes people re-type what they have already written "has failed the first job of an interviewer."

**Small batches.** A turn may contain 2-3 answerable prompts at most. Subparts are counted individually, so a question with 5 subparts uses up 5 questions. If the questions don't fit on one screen and the user has to scroll, the batch is too large. Where possible, structured tap-through questions are preferred.

**No repeated questions after a break.** When setup is run again and finds a paused configuration, Claude is to greet the user with: "Welcome back. You paused at [section]. Your earlier answers are saved. Pick up where we left off, or start over?" Questions that were already answered are not to be re-asked.